**Effort curves are per workload and per model**

An effort curve, the quality and cost measured across Claude API effort settings, describes one workload on one model. It does not automatically hold once either changes. Keep the sample requests and the outcome check in the location the report records, so that the sweep can be repeated. Three events call for a re-sweep: a model migration, a major prompt change, and a shift in the workload.